Before giving a group a tool like Claude Code or Claude Cowork, a Claude Enterprise admin can ask two questions. Will it alter what these people do each day? And does the goal of the rollout give a reason to wait, either because one team should pilot Claude first or because a review has to finish? Those questions are the two main considerations behind the surface-access decision, where a surface is any place in which members use Claude.